`comparer-programmes-et-lieux` is one of the two skills in M2Immo, a Claude plugin for new-build property in France. The skill compares several new-build residences from the M2Immoneuf catalogue and places them on a map. It gives distances to reference places, namely work, a train station and a school, and it includes plans in PDF format.